`isRequired` and `isSecret` are two boolean fields on a header object in an MCP Registry `server.json`. In the example listing for the remote Model Context Protocol (MCP) server `com.example/acme-analytics`, the `X-API-Key` authentication header sets both of them to `true`, marking it as required and as secret. The object lives in the `headers` array of a `remotes` entry. The MCP Registry is currently in preview.

```json
"headers": [
  {
    "name": "X-API-Key",
    "description": "API key for authentication",
    "isRequired": true,
    "isSecret": true
  }
]
```